**Check support one change at a time**

Support for one cache-safe change on the Claude API does not imply support for another. Claude Opus 4.8 accepts cache-preserving tool changes (beta) and system-prompt changes but is absent from the `effort` list, which is Claude Opus 5, 5.5 and 5.6, Claude Sonnet 5.5 and 5.6, Claude Fable 5.1 and 5.2, Claude Mythos 5.1 and 5.2, and Claude Haiku 5.5 (thinking on only), under beta `mid-conversation-output-config-2026-07-01`. All three escape hatches place the change in a system message within `messages[]`, following the cached prefix, in place of a top-level edit.